**`user_profile_id` with `InvokeModel` and `Converse`**

`user_profile_id` is the body field that attributes a Claude request on Amazon Bedrock to an end customer's user profile. Its position depends on the operation. With `InvokeModel`, put it at the top level of the body. With `Converse`, put it in the body's `additionalModelRequestFields` object, as in this fragment with the other fields omitted:

```json
{
  "additionalModelRequestFields": {
    "user_profile_id": "uprof_011CZkZCu8hGbp5mYRQgUmz9"
  }
}
```